**Vendor key format check in the road trip planner's setup script**

`./agents/setup.sh`, the setup script of Anthropic's road trip planner quickstart, refuses any vendor key that contains quotes or spaces. The keys in question are `NATIONAL_PARK_SERVICE_API_KEY` and `WINDY_API_KEY`, filled into `.env`. The script enforces this restriction because it interpolates each key into a YAML body.